**Our serializer skips blank fields. Problem?**

*Before saving a response, our storage layer discards any content block that has no text. Seemed harmless on our old setup. We run a tool-calling agent and are adopting Claude Fable 5.2 through the Messages API.*

Exempt `thinking` blocks from that cleanup. With Claude Fable 5.2, each `thinking` block is passed back unchanged on every turn, and the rule covers empty blocks as well as those with text. A filter that drops blank ones, or a step that rewrites their contents, breaks that rule. In your tool-use loop, the request that delivers the tool results should also carry the `thinking` blocks, exactly as Claude Fable 5.2 returned them. Store the blocks as received so you can replay them intact.